**Q: To keep my history small I overwrite the previous paused assistant message with the newest one. Now I get HTTP 400s from the Claude API. Related?**

Very likely. Each response with `stop_reason: "pause_turn"`, which the API returns when its server-side tool loop reaches the iteration limit, has to stay in `messages`. A tool call and its result can be split across responses: a later response may begin with the result of a call that was made in an earlier one. Overwriting the earlier message removes that call, and the API rejects a request with a 400 when the tool call is missing. Append every paused response as its own new assistant message, unchanged, and leave the earlier ones where they are.